**Do I have to parse Claude's prose to figure out what to replace in the file? That sounds fragile.**

You don't. For the text editor tool's `str_replace` command, Claude constructs a properly formatted tool use request in the Messages API response, holding the old text and its replacement as fields:

```json
{
  "type": "tool_use",
  "id": "toolu_01A09q90qw90lq917835lq9",
  "name": "str_replace_based_edit_tool",
  "input": {
    "command": "str_replace",
    "path": "primes.py",
    "old_str": "for num in range(2, limit + 1)",
    "new_str": "for num in range(2, limit + 1):"
  }
}
```

Your application extracts `path`, `old_str` and `new_str`, performs the replacement in the file, and returns the results to Claude. The `old_str` value must match the file exactly, whitespace and indentation included.